**If Cowork builds our board packet once, I assume we have to start it over by hand every month. Is that right?**

That isn't how Anthropic presents it. According to the page for Anthropic's webinar "Cowork for Nonprofits," scheduled tasks turn a one-time build into a recurring one. Cowork is Claude you can hand work off to, and the webinar teaches how to use scheduled tasks with it so that, in Anthropic's words, "board packets, funder updates, and monthly reports assemble themselves." The one-hour session demonstrates this: the presenters build a real nonprofit deliverable live and then put it on a schedule so that next month's version is ready before anyone asks. Board packets are one of the three examples that Anthropic names.